A youth soccer coach wants forty parents to read the season handbook she wrote in Claude Docs, and most of them have no Claude account.

The sharing option "Anyone with the link" fits, where her plan and any organization settings allow it. People who use the link can only view the doc. Whether they need to sign in depends on the doc's age: most docs created after 4 PM PT on December 14, 2026 open without signing in or having a Claude account, while older docs need sign-in.

There is a catch for her handbook. People who aren't signed in won't see comments, charts, diagrams, or some other parts of the doc. If the carpool plan exists only as a diagram, signed-out parents will miss it, so she should also write it out as text.